**Q: Full import list for console tracing with the Anthropic Go SDK, please, and what each OpenTelemetry package is there for.**

Four OpenTelemetry packages cover it:

```go
import (
    "go.opentelemetry.io/otel"
    "go.opentelemetry.io/otel/exporters/stdout/stdouttrace"
    "go.opentelemetry.io/otel/propagation"
    sdktrace "go.opentelemetry.io/otel/sdk/trace"
)
```

- `go.opentelemetry.io/otel` handles registration, through `otel.SetTracerProvider` and `otel.SetTextMapPropagator`.
- `go.opentelemetry.io/otel/exporters/stdout/stdouttrace` provides the console exporter, created with `stdouttrace.New(stdouttrace.WithPrettyPrint())`.
- `go.opentelemetry.io/otel/propagation` provides the propagator, `propagation.TraceContext{}`. OpenTelemetry for Go registers no propagator by default, and without one the SDK sends no `traceparent` header.
- `go.opentelemetry.io/otel/sdk/trace` provides the tracer provider. It is imported under the alias `sdktrace`, which is why the setup code reads `sdktrace.NewTracerProvider(sdktrace.WithSyncer(exporter))`.